**Q: I've been matching on error message strings to work out what kind of API error I got in Go. It feels fragile. Is there something better in the Anthropic SDK?**

There is. Version 1.38.0 of the Anthropic Go SDK (anthropic-sdk-go), released 2026-04-23, added a `Type()` method on API errors for identifying the kind of error. On 1.38.0 or later, call `Type()` on the API error instead of inspecting its message text. That release also included an addition for structured outputs: support via `Schema any` with auto-parse. Upgrading to 1.38.0 therefore gives you both the error kind method and automatic parsing for structured outputs.